**Q: The `claude setup-token` token is tied to my claude.ai account, so I figured it does everything a normal Claude Code login does. Will Remote Control and my MCP tools work with it?**

Only partly. The long-lived token, which you set as `CLAUDE_CODE_OAUTH_TOKEN`, does authenticate with your claude.ai account, but two things are out of its reach: it can't establish Remote Control sessions, and it can't fetch claude.ai connectors. MCP (Model Context Protocol) servers that you configure locally keep working as usual. So the answer for your tools depends on where they come from: locally configured servers are fine, while anything that arrives as a claude.ai connector won't be fetched.